PreCompact hook support was added in Claude Code 2.1.105, and it lets hooks block compaction. A hook has two ways to do so. It can exit with code 2, or it can return this JSON:

```json
{"decision":"block"}
```

Either signal is enough on its own for the PreCompact hook to stop Claude Code from going ahead with compaction.